A student preparing for a cloud exam wants an AI agent to look up how Amazon Web Services (AWS) products work. He wonders whether he has to hand over account credentials just to read reference material, and whether that changes once he starts running things.

The AWS MCP Server, a managed server that connects agents to AWS through MCP, draws a line between the two kinds of work. Agents can search AWS documentation and retrieve service information without authentication, so his reading needs no sign-in.

Three activities do require authentication: executing AWS API calls, running Python scripts in a sandboxed environment, and following curated skills. For these, the agent authenticates through the user's existing IAM credentials, meaning the AWS access credentials he already holds. When his practice moves from looking up a service to calling its API, the agent will need those credentials.